**One monthly bill for API calls, playground chats, and other services**

When a calendar month ends, an organization with a paid usage contract for the Claude API gets a bill delivered by Stripe. API calls are on it, playground chats are on it, and so is usage of other services on the same account, all added together by Anthropic. This end-of-month document is the usage invoice, and it applies to contract customers rather than to those who prepay for usage credits.